**Plan mode with `useAutoModeDuringPlan` off or no auto mode**

Turning off `useAutoModeDuringPlan` in Claude Code, or working in a session where auto mode isn't available, changes how plan mode treats shell commands. Any command outside the built-in read-only set prompts for your approval, with no auto mode classifier reviewing it for you. Enabling the sandbox's auto-allow mode doesn't remove these prompts. The exception is an interactive terminal session with bypass permissions available, where planning commands can run with neither a prompt nor the classifier.